**The `required` array in an MCP tool's input schema**

The `required` array in an input schema names the inputs that Claude must always send when calling an MCP tool. The MCP Python SDK fills it with the function parameters that have no default value. For the signature `day: date, hour: int, people: int = 1`, the schema is:

```json
{
  "type": "object",
  "properties": {
    "day": {"type": "string", "format": "date"},
    "hour": {"type": "integer"},
    "people": {"type": "integer", "default": 1}
  },
  "required": ["day", "hour"]
}
```

Since `people` has a default, it stays out of the array, and Claude may omit it.